**Where to find trust and safety information for the old Claude Science app**

Anyone looking for trust and safety information related to the Claude Science desktop app, whose standalone access ended on December 16, 2026 (January 8, 2027 for Enterprise), is pointed to two Anthropic sites. One address is trust.anthropic.com, which is the Anthropic Trust Center. The other is anthropic.com/transparency, which is the Transparency Hub.